**The pinned environment for Claude Code MCP policy entries**

The pinned environment is what Claude Code v2.1.219 or later uses to expand `${VAR}` references in `allowedMcpServers` and `deniedMcpServers` entries. A server's configured value, by contrast, expands from the live process environment, like the rest of `.mcp.json`. Pinning means a variable set by a project or user settings file can't change what an allowlist entry means. A policy entry still depends on the launching shell's value for each variable it references, so use literal URLs and commands in entries you rely on for enforcement.